`updated_at` is a read-only String attribute of the Anthropic Terraform provider's `anthropic_beta_claude_tag_slack_workspace` resource. It gives the time Claude Tag's record of the Slack workspace last changed. The value moves on every change to a setting, and it can also move when something that no response holds changes. A later value therefore says to read the workspace again, not that a setting changed. Attaching or detaching a Bundle does not by itself move it.